**Preprocessing in a RAG pipeline**

Preprocessing is the part of a RAG (retrieval-augmented generation) pipeline with Claude that happens ahead of time. It covers three steps: chunking the source text, generating an embedding (a numerical representation) for each chunk, and storing the embeddings in a vector database. After that the system pauses and waits. Embedding the query, searching for similar chunks, building the prompt and sending it to Claude all begin only after a user submits a question.